**Briefing: the 403 errors of the Claude Tag API**

The beta Claude Tag API answers with HTTP 403 under the five error codes below. Two of them concern the credential on the request, and three concern the organization.

*Problems with the credential*

- `organization_level_scoped_api_key_required`: the credential presented is not a scoped API key bound at the organization level.
- `api_key_scope_missing`: the API key does not have the scope that this request needs. A read calls for `read:claude_tag`, and a change calls for `write:claude_tag`.

*Conditions in the organization*

- `claude_tag_writes_not_enabled`: the organization does not have changes through the Claude Tag API enabled.
- `compliance_configuration_restricted`: the compliance configuration of the organization prevents Claude Tag from storing anything new.
- `claude_tag_credentials_not_enabled`: Bundle Credentials are not enabled for the organization. An organization owner is able to delete the credential in claude.ai.

Since the status is the same in every case, `error_code` is the field that separates them. The details object of each of these errors repeats that code; for example, `BetaAPIKeyScopeMissingErrorDetails` has this shape:

```json
{ "error_code": "api_key_scope_missing" }
```

Two pairs are easy to confuse. A refused change may come from a key without `write:claude_tag` or from an organization where API changes are not enabled, and these have different codes. The word "credential" also appears in two different errors: `organization_level_scoped_api_key_required` says the credential is not an organization-level scoped API key, while `claude_tag_credentials_not_enabled` says the organization has not enabled Bundle Credentials.